**Why a task opens another session's design when a chat can't**

In Claude Desktop on third-party (3P), a user may find that Claude is unable to open another session's design, slide deck, or live artifact from a chat, yet opens the same item from a task. That split appears when an administrator has disabled one of two tools: the block on other sessions' items applies to chats and leaves tasks alone. It holds for as long as `disabledBuiltinTools` lists `mcp__session_info__list_sessions` or `mcp__session_info__read_transcript`.